**Giving Claude your own retrieved passages and getting citations back**

Retrieval-augmented generation (RAG) means fetching relevant text first and then supplying it to the model along with a question. A developer who already has such passages, and who wants the answer to cite them, needs a way to pass that text to Claude as retrieved material. The Claude API feature for this job is the `search_result` content block. Go developers using the Anthropic Go SDK send one through the `OfSearchResult` member of `anthropic.ContentBlockParamUnion`.